Hana leads a development team at a Claude Enterprise company and wants two answers about a code review plugin: what is inside it, and whether a scan of its contents turned anything up.

Get Plugin (`GET /v1/organizations/plugins/{plugin_id}`) in the Claude API's Plugins API shows both in its example response:

```json
{
  "components": [
    {"description": "description", "name": "review-pr", "type": "skill"}
  ],
  "content_scan": {
    "assessment": "warn",
    "reason": "credential_exposure",
    "status": "completed"
  }
}
```

The `components` array lists the Plugin's parts, each with a `name`, a `description` and a `type`; here there is one component, `review-pr`, of type `skill`. The `content_scan` object carries `status`, `assessment` and `reason`. In this example the status is `completed`, yet the assessment is `warn` with the reason `credential_exposure`, so Hana reads all three fields together and does not stop at the status.